Claude Sonnet 4 received higher rate limits on the Claude API on July 17, 2025, and Claude Opus 4 received them one week later, on July 24, 2025. Anthropic's stated aim was more capacity to build and scale with Claude. Accounts with usage tier 1–4 rate limits got each increase immediately and did not have to take any action.